At a crossword-magazine publisher, one Go binary submits bulk clue-writing jobs to Claude and a second one collects the answers later. The submitter now uses a beta feature. The collector's author asks whether his waiting and downloading code has to change too.

For a Message Batches API batch handled on `client.Beta.Messages.Batches` in the Claude Go SDK, the `Beta` types continue past creation. Polling takes `BetaMessageBatchGetParams`, fetching results takes `BetaMessageBatchResultsParams`, and a successful result is a `BetaMessageBatchSucceededResult`.

```go
batch, err := client.Beta.Messages.Batches.Get(ctx, id, anthropic.BetaMessageBatchGetParams{})
if err != nil {
    log.Fatal(err)
}

// once the batch has ended:
stream := client.Beta.Messages.Batches.ResultsStreaming(ctx, batch.ID, anthropic.BetaMessageBatchResultsParams{})
defer stream.Close()
```

The collector's type switch should match `anthropic.BetaMessageBatchSucceededResult` in place of `anthropic.MessageBatchSucceededResult`. Results arrive in any order, so they are keyed by `CustomID`.